Two common ways of shortening a history, summarizing in the background and summarizing everything except the newest turns, have an append-only version on Claude Platform, one that leaves thinking in the retained turns valid. The server produces the summary as a signed block, and the application swaps it in for the older messages. The feature is called on-demand compaction. It is still a beta, enabled by the header value `compact-2026-09-04`, and a request invokes it by including `"compaction": {"type": "summarize"}`. Model coverage varies by platform; Claude Fable 5.2, for example, is not covered on Amazon Bedrock.